**Q: RTMS vs. Meeting SDK bot on Zoom: what media does each get, and which is heavier?**

Per the comparison in the Zoom plugin from Anthropic's knowledge-work-plugins repository, an RTMS (Real-Time Media Streams) bot receives audio, video, text, share and chat over WebSocket. A Meeting SDK bot gets raw audio, video and share through the SDK. On resources, the plugin rates the RTMS bot as lower because it uses WebSocket only, and the Meeting SDK bot as higher because it runs the full SDK. Text and chat appear in the RTMS bot's media list, while the Meeting SDK bot's list names raw audio, video and share.